Between every pair of back-to-back voice notes, a field-inspection app inserts a fake reply reading "OK". Its developer believed that Claude conversations had to alternate strictly between the person and the assistant, and inspectors often dictate several observations before asking anything.

The padding is unnecessary. The Claude Messages API accepts consecutive messages that share a role and combines them into a single turn. With the Anthropic Python SDK, the transcribed notes are sent as they are:

```python
import anthropic

client = anthropic.Anthropic()
response = client.messages.create(
    model="claude-opus-5-6",
    max_tokens=1024,
    messages=[
        {"role": "user", "content": "North stairwell light is out."},
        {"role": "user", "content": "Handrail is loose on level two."},
        {"role": "user", "content": "List these as repair tickets."},
    ],
)
```

These three entries become one `user` turn. One ordering rule still holds: the first message in the array must have the role `user`.